**Q: We turned on HIPAA for our Claude Enterprise org but never did the extra setup for Claude Code and Cowork. People can still open both tools, so they're covered by the BAA, right?**

Being able to use them doesn't mean they're covered. If your organization has enabled HIPAA but the Primary Owner hasn't applied the HIPAA configuration to Claude Code (local mode) and Cowork (local mode), Anthropic's Business Associate Agreement (BAA) works like this:

- Claude Code in the terminal and in the Code tab of Claude Desktop is covered only through zero data retention (ZDR) for Claude Code, which is available for qualified accounts only.
- Claude Code without ZDR is not covered.
- Cowork is not covered.

Members can still use both products wherever an Owner has them turned on.